# Diagnostic checklist: a link didn't work in Cowork

Two different actions involve links in Cowork: Claude fetching a page to read it, and you clicking a link in the preview of an HTML file that Claude wrote. Identify which one failed, then check the causes below. They apply to tasks on your computer in the latest version of Claude Desktop. Earlier versions and cloud tasks can differ, and not every account has the fetch prompt.

## Claude fetches nothing at all

Web fetch isn't available in some organizations, and Claude fetches no links there. A related admin setting leaves fetching on but requires a prompt before each fetch.

## Claude can reach some pages but not others

Check whether your organization deploys Claude Desktop with its own model provider. If it does, the standard prompt rules are set aside, and your admin's list of allowed hosts determines which pages are reachable. An admin may instead set up a connector that fetches pages for Claude, and the connector then makes the decision in place of the list.

## Claude read a page but asks about its links

In **Manual** mode, outside own-provider deployments, links on a fetched page are free to follow only when they point to the same site as the fetched address. A redirect to another site removes that allowance for every link on the page.

## You click a link in the preview and nothing happens

When the HTML file is in a folder on your computer, its text must contain the link's address, or the link does nothing. One example is a script that builds the address at the moment you click. This rule applies to own-provider deployments as well.